The baseline in the Claude Cookbook context engineering notebook (March 20, 2026) is a run of its research agent with no context-management configuration. It comes first in the notebook. In Python, the notebook's own helper `run_research_session` is called with the task prompt `RESEARCH_TASK` and no `context_management` argument:

```python
baseline = run_research_session(RESEARCH_TASK, label="baseline", max_turns=12)
```

That single run is then read through two lenses: what happens on a 1M-token context window, and what would happen on a 200K window.